Zoe's script is meant to restore files when her agent's run goes wrong, but on a failed run it crashes before reaching the rollback code.

In the TypeScript Claude Agent SDK, a single-shot `query()` throws after yielding an error result. Code that uses file checkpointing (backups of files that `rewindFiles()` can restore) should therefore wrap the capture loop in try/catch. Here `response` comes from `query()` with `enableFileCheckpointing: true` and `extraArgs: { "replay-user-messages": null }`:

```typescript
try {
  for await (const message of response) {
    if (message.type === "user" && message.uuid && !checkpointId) {
      checkpointId = message.uuid;
    }
    if ("session_id" in message && !sessionId) {
      sessionId = message.session_id;
    }
  }
} catch (error) {
  console.error(`Session ended with an error: ${error}`);
}
```

If the failure was an error result, the loop has already captured both IDs. Connection or process failures yield no result message, so Zoe guards her rewind with `if (checkpointId && sessionId)`.